A brainstorm with Claude in a Slack thread went off track, so Leila, a marketing writer, sent this and figured the earlier conversation was erased:

```
@Claude !restart
```

Claude Tag archives sessions that Claude stops using; it doesn't delete them. That covers a thread's session after `@Claude !restart`, a session that closed because the thread's first message was deleted, and the channel-level sessions Claude replaces after about an hour of quiet or about a day of age.

An archived session keeps its full transcript until one of three things happens: the channel's or workspace's data is deleted, a retention period for sessions deletes the session, or the session is deleted through the Compliance API. Deleting the thread's first message wouldn't erase Leila's brainstorm either, so she needs one of those three routes.